Some GoHighLevel requests fall outside task management, and no installed skill matches them. For those cases, the Task Manager for GoHighLevel plugin for Claude has a skill that can read or modify the areas of GoHighLevel beyond tasks and list all that MakeBox can do in them. According to its description, it applies when nothing else installed fits, "always before the first tool call". That skill is more-gohighlevel-tools.